**`create`, `validate`, `update`: the CMEK sequence in Python**

`create`, `validate`, and `update` are the Python SDK methods that set up a customer-managed encryption key (CMEK) through the Claude Platform Admin API, in that order. The first two live on `client.organization.external_keys` and the third on `client.organization.workspaces`. The third call attaches the key and can't be undone. If the key is later deleted, Anthropic can't recover the data it protects.

```python
client = anthropic.Anthropic()

external_key = client.organization.external_keys.create(
    display_name="<friendly-name>",
    geo="us",
    provider_config={"type": "aws", "kms_arn": "<key-arn>"},
)
validation = client.organization.external_keys.validate(external_key.id)

# Run only after validation.status is "success"
workspace = client.organization.workspaces.update(
    "<workspace-id>", external_key_id=external_key.id
)
```